**Q: I put a try/except around my Claude call to catch the case where all my fallback models say no. It never fires. Why?**

Because that case doesn't raise an error. With client-side fallback, the beta Claude SDK middleware for the Messages API, a refusal triggers this sequence: your original request goes to the next model in your list, then to the one after it if that model also declines, and so on. The sequence stops as soon as a model answers or the list runs out. If it runs out, the call returns the last refusal as a response. An exception handler therefore won't see an all-models-declined outcome. Inspect the returned response, including its stop reason, to detect that the final result was still a refusal.